Google Analytics by Markifact is a plugin listed in the Claude marketplace. Its developer is Markifact, and its purpose is to let people report on and configure Google Analytics from within Claude. The marketplace files it under two categories, Marketing and Websites. The name joins the service it works with, Google Analytics, to the company that made it.